**A nightly drift job with a blind spot**

To catch hand edits, a comic-publishing platform runs `terraform plan` every night and alerts on any difference. The job stayed silent when a teammate enabled a federation rule in an extra workspace.

The Anthropic Terraform provider takes no action when someone outside Terraform enables a rule in another workspace. The rule stays enabled there, and a plain plan reports no changes. The addition appears only in a refresh-only plan, in the rule's `workspace_ids` attribute:

```bash
terraform plan -refresh-only
```

Timing matters for the nightly job. The next `terraform apply` saves the new list in state, and no later plan shows the change. Running the refresh-only plan before each apply closes that gap. The Compliance API records the change and who made it. While `applies_to_all_workspaces` is `true`, the rule is already enabled everywhere, so the edit affects only the list.